**Is there anything written up about how Anthropic's own sales development people use Claude? I'd like a firsthand account.**

There is one. John Albert, a business development rep (BDR) at Anthropic, wrote an article titled "How Anthropic's business development team uses Claude to run inbound and outbound at scale." It was published on August 7, 2026, and is filed under the product Claude Cowork. Albert describes three main uses his team makes of Claude: researching account books, drafting replies to customers, and handling the ad-hoc requests that previously had to queue behind data teams. It is a first-person account from someone doing the job, so the workflows it covers are the ones Albert and his teammates run themselves.